**Q: I've read latency tips that list `max_tokens` as an output limit for Claude. My reviewer rejected a pull request that lowers it for speed. Who's right?**

Your reviewer is. Even where general latency advice suggests `max_tokens` as an output limit, use it only as a backstop. It is a stop that the Claude API enforces on one response, and the model can't see it, so a lower value cuts work off instead of guiding the model to finish sooner. With thinking on, the cap covers thinking and tool calls as well as text, and a low value can end a request before any answer exists. Set it above what healthy tasks need. At that level it rarely moves p50 or p90 latency, and it is judged on the worst case.